**My notes say Claude Code only refreshes a marketplace during a plugin install if the lookup fails first. Still right?**

That describes versions before v2.1.232. On those releases, when you ran `/plugin install <name>@<marketplace>`, Claude Code refreshed the marketplace (the plugin catalog) you named only after the plugin lookup had missed, and it did so only if auto-update was turned on for that marketplace. A marketplace with auto-update off got no refresh at that point.

The current behavior is that naming the marketplace makes Claude Code refresh it before looking the plugin up, although the refresh doesn't run in some cases, such as when you're offline. Keep your note only for machines still running a version earlier than v2.1.232.